**Q: Walk me through the sequence when Claude uses one of my functions. I pictured Anthropic calling my endpoint in the middle of the request.**

That picture is off: a function you define is a client tool, and your application runs it between two Messages API requests.

1. The first request carries the tool definition and the user's question, for example a `get_weather` tool and "What's the weather in San Francisco?". Claude responds with a `tool_use` block naming the tool and its arguments.
2. Your code performs the lookup.
3. The second request delivers the output in a `tool_result` block, and Claude uses it to write the answer, such as "The current weather in San Francisco is 15 degrees Celsius with partly cloudy skies."